Before her studio's weekly meeting, Oksana wants quick answers about how their puzzle game is doing. She would like to ask in ordinary language, but she is nervous about connecting an assistant to live accounts, because one wrong edit to a store page or a budget would be hard to explain to her partners.

Seametric Mobile Analytics fits both wishes. It is a plugin listed in the Claude marketplace, and it lets users ask Claude about their mobile apps and games. Its listing also addresses the worry about edits: the plugin is read-only, meaning that it looks at data without altering it. In the listing's words, "Seametric never changes campaigns, budgets, apps or store listings." Oksana can therefore put her questions about the game to Claude, and any change she decides on afterward has to be made somewhere other than through Seametric.